**Q: So with Brand Voice, a cold email and an enterprise proposal would share one brand voice but differ in tone. Is that deliberate?**

Yes, it is one of Tribe AI's key design decisions for the Brand Voice plugin for Claude Cowork. The plugin's README states it as "Voice is constant, tone flexes" and calls it a clear mental model for enforcement, the step in which AI-generated content is written against your brand guidelines. According to the README, the voice stays constant while formality, energy and technical depth adapt automatically for cold emails, enterprise proposals and LinkedIn posts. The enforcement skill has a reference file named for the idea, `voice-constant-tone-flexes.md`.